To see artifact-creation activity for a particular day, an organization can use the Analytics part of the Claude platform's organization API. That activity is reported in buckets, each one pairing an artifact type with whether the artifacts are shared, written as (`artifact_type`, `is_shared`). The object that carries one such bucket's activity for one day is named `AnalyticsArtifactActivity`.